PHP offers no callback for mutating the `tool_result` block that the Claude SDK's beta tool runner generates after running a tool. The way around this is replacement: the program writes the result itself, with whatever fields it needs, and supplies it in place of the automatic one. Nothing is appended twice, since supplying messages marks the state as mutated and the runner leaves out its own append for that turn. The method that does this is `pushMessages()`. In the example, `$block` is a tool call from `$message` and `$searchDocuments` is the tool.

```php
$result = [
    'type' => 'tool_result',
    'tool_use_id' => $block->id,
    'content' => $searchDocuments->run($block->input),
    'cache_control' => ['type' => 'ephemeral'],
];
$runner->pushMessages(
    ['role' => 'assistant', 'content' => $message->content],
    ['role' => 'user', 'content' => [$result]],
);
```